Two different bugs produce the same 400 Bad Request in a rail-freight company's exporter for Claude Code transcripts. One worker pool shares a single saved position across sessions, and a low-priority queue sometimes waits two days between pages.

Both problems involve the page cursor, the `next_page` value sent back as `page` to the Compliance API local session messages endpoint (Claude Enterprise only). A cursor belongs to the session and the `order` it was issued under. Using it with another session or another `order` returns 400 as an invalid cursor, so store cursors per session and per order. Separately, a walk's cursors expire 24 hours after its first page, and an expired cursor returns 400 telling you to start over without `page`. The restarted walk reflects the current retention boundary, so calls that have since aged past retention are no longer returned.